Both `status` and `previous_status` draw on the same three values in `org_security_control_attestation_updated` activities, the Security posture events in the Activity Feed of Anthropic's Compliance API. The values are `completed` for Completed, `accepted_risk` for Accepted risk, and `control_failed` for attested as Failed. `status` reports the attestation's value and is left out when the attestation was cleared. `previous_status` reports what the value was before this change and is left out when `action` is `attested`.